A junior buy-side analyst keeps writing long openings that bury the point, and her lead wants the first page to say what the firm expects from the print. Page 1 of the report template in S&P Global's earnings-preview-beta skill, from the plugin in anthropics/financial-services, sets a compact shape: an executive thesis of 2-3 short paragraphs plus bullet points. The bullets cover six items. EPS gives the report's own estimate against consensus, with a rationale. Revenue does the same. Guidance says what to expect on forward guidance. Key metric names the most important sub-headline number to watch. Stock catalyst explains what would move the stock up or down after the results. Key debate states what bulls and bears disagree on. An opening of 1-2 sentences states the expectation, and a later 1-2 sentences give the overall read on the setup.